**Opening 7844 for TCP alone is not the full rule**

A firewall rule that permits outbound 7844 over TCP but omits UDP falls short of the network prerequisites for a Claude Platform MCP tunnel host (research preview), since both protocols are listed. A separate rule has to let 443 TCP out to `api.anthropic.com`. Software and upstream needs round out the list: Docker with Docker Compose, and one or more running MCP servers that the host can reach at their `routes` addresses. The destination for the 7844 traffic is the tunnel edge.